**Scope of `@JsonClassDescription` versus `@JsonPropertyDescription`**

`@JsonClassDescription` goes on a whole class, while `@JsonPropertyDescription` goes on individual public fields. For the Claude Java SDK's tool runner (a beta helper that executes tools on Claude's behalf), that placement decides the meaning: the class-level text describes the tool, and each field-level text describes one parameter. Both annotations are imported from `com.fasterxml.jackson.annotation`.

```java
@JsonClassDescription("Add two numbers together")
static class CalculateSum {
    @JsonPropertyDescription("First number")
    public double a;

    @JsonPropertyDescription("Second number")
    public double b;
}
```